**Dragging between two points**

A drag in the Claude Messages API's `computer` toolset is defined by two points: it begins at `start_coordinate` and ends at `coordinate`. Each point is a two-number array whose first value is the pixel distance from the left edge and whose second is the pixel distance from the top edge. The points go in a `ComputerLeftClickDragInput` inside a `ComputerLeftClickDragToolUseBlock`, under the action name `left_click_drag`.

```
coordinate: array of number          minItems: 2, maxItems: 2
start_coordinate: array of number    minItems: 2, maxItems: 2
```